A firmware developer for smart thermostats is writing raw HTTP requests, with no SDK, to start an agent that works on his GitHub repository. He has the session body drafted and is checking what else the request must carry.

GitHub access in Claude Managed Agents is a beta feature, and it requires a beta header. Beta headers give access to experimental features and new model capabilities before they become part of the standard API. The value for this feature is:

```
managed-agents-2026-04-01
```

This is the single required beta header for GitHub access, which covers mounting a `github_repository` resource in a session, rotating its token and working with the GitHub MCP server. Because GitHub access is in beta on every model, switching models doesn't remove the requirement. The feature is offered in beta on the Claude API, Claude Platform on AWS and Claude Models on Google Cloud (Anthropic managed).